**How can I check that some random agent can't borrow my vault and get into the MCP server through the grant?**

Test exactly that case. With workload authorization grants (beta) on self-hosted Claude Managed Agents, the authorization server sets which agents get a token. Take an agent that the authorization server doesn't know, give it the same MCP server entry and the same vault, start a session, and ask for an MCP tool.

Note the session ID and search your self-hosted servers' logs for it. The logs must show a `cause` of `grant_refused` and an `answer` of `invalid_grant`. If they don't, fix the cause, wait 5 minutes, and rerun all of the grant tests in new sessions.